On a Tuesday afternoon, a data engineer named Olu needs to rename a function across a project and talk through a failing script. It is a single job, and he already has a terminal open. He has started sketching a Python program around the Claude Agent SDK to do it and wonders whether he is overbuilding.

He is. For interactive development, or for one-off tasks run from a terminal, the tool to pick is the Claude Code CLI. The CLI is Claude Code's terminal interface, and it is built for daily interactive use. The Agent SDK serves a different need: embedding Claude Code's agent in your own Python or TypeScript application, in a process you operate. Olu has no application to embed anything in, so he can set the program aside and do the work directly in the Claude Code CLI.